**Q: With Claude Code's sandboxed bash tool, I believe I get told when Claude reaches for something out of bounds, and then I decide. Is that how it works?**

Yes. Claude Code uses Anthropic's sandbox runtime, introduced as a research preview on October 8, 2025, to sandbox its bash tool. Claude runs commands within the limits that you set. Anthropic describes those commands as safer by default and needing fewer permission prompts, so Claude can run more autonomously. If Claude tries to access something outside the sandbox, you are notified immediately and can choose whether or not to allow it.